Putting a Google Sheets chart onto a slide, borrowing slides from another presentation, or shuffling the order of a deck are all jobs Claude can take on inside a presentation. The same goes for summarizing the deck, adding new slides, writing or restyling text, and inserting tables and images. These capabilities come with the Google Slides plugin, which is offered in the Claude marketplace.